**Q: What job does Claude do inside Adalat AI's WhatsApp helpline, and which languages does it cover?**

Summarization and translation are Claude's role in the helpline, according to Anthropic's case study. Adalat AI, which selected Claude Sonnet 4.5 and Haiku 4.5, deals with court orders that are often lengthy, written in formal English legal jargon and impenetrable to non-lawyers. Claude condenses these documents into clear, actionable takeaways and translates them into the language the user chooses. At the time of the case study, the choices were English, Hindi, Kannada and Malayalam. Translation is needed as well as summarization because, in the case study's words, "A perfectly accurate English summary doesn't help a Kannada-speaking farmer."